# How Claude discovers OAuth settings for an MCP connector

A connector is an MCP server that people use from Claude on claude.ai or in the desktop app. When that server requires authentication, Claude cannot connect until it has completed OAuth discovery, the process of learning which authorization server issues tokens and how to identify itself there. A breakdown during discovery can produce the message "Couldn't reach the MCP server" while the MCP endpoint is online and answering, so the wording does not prove a network fault.

Discovery begins with the server's `401` response. That response can carry a `WWW-Authenticate` header whose `resource_metadata` pointer tells Claude where to look. Without the pointer, Claude searches the standard `/.well-known/` paths on the MCP server's origin for two documents: protected resource metadata and authorization server metadata. If those paths answer `404` and nothing has directed Claude elsewhere, it has no way to locate the authorization server.

A second round follows when the authorization server lives on another host. Claude reads the protected resource metadata from the MCP server, takes the host named in `authorization_servers`, and sends further discovery requests there. A host behind a different CDN or web application firewall (WAF) has to be reachable from Anthropic's egress range as well, meaning the addresses that Anthropic's outbound traffic comes from.

Discovery also has to leave Claude with a client identity. Three routes provide one:

- RFC 7591 dynamic client registration (DCR), advertised by a `registration_endpoint` in the authorization server metadata
- Client ID Metadata Documents (CIMD), advertised by `"client_id_metadata_document_supported": true`
- a pre-registered client

Any one of the three is enough. With none of them, Claude cannot obtain a client identity and discovery fails.